`relaunchEnforcementHours` sets how long Claude Desktop users can keep working after a managed-configuration change that needs a restart (24 hours by default). Once that time is up, a restart dialog blocks the app. Claude Desktop then restarts by itself after 2 minutes with no activity and no running task. There is one exception to the waiting period: when a mobile device management (MDM) profile that sets more than app-behavior keys first reaches a running app, the dialog can show with no countdown.